Before committing a year of her PhD to an idea, Folasade wants to know whether someone has already published it. Her searches return hundreds of hits, and skimming them all to see how each experiment was done would take weeks.

The PubMed connector in Claude for Life Sciences is the right tool here. A connector links Claude directly to an outside platform or database, and this one provides access to millions of biomedical research articles and clinical studies. Claude can access both abstracts and full papers.

Folasade can ask in natural language and receive responses with source citations. She might have Claude clarify the experimental approaches others have taken, identify their key findings, and help determine the novelty of her idea and the applicability of earlier results. Claude can also surface specific papers for her to read more deeply.